Redacting a memory version clears exactly four fields: `content`, `content_sha256`, `content_size_bytes`, and `path`. The operation belongs to Claude Managed Agents memory stores, a public beta in which every change to a stored text file leaves a historical snapshot called a memory version. All other fields on the snapshot are kept, so the actor and the timestamps still document that a change took place even though its text is gone.